Three requests into a session, a fitness-coaching app crashes while reading the sandbox ID from Claude's reply. The first two replies, which built workout charts with the code execution tool, included one. The third did not, and the developer's quick patch clears the stored value whenever that happens.

That patch loses files. In a Claude API manual loop, a later response may have no `container` field. The right move is to keep the last `container.id` already received and continue sending it as `container` on later requests. A request without it runs in a new container, where earlier files are missing. In Python, update the ID only when a response brings one:

```python
if response.container:
    container_id = response.container.id

messages.append({"role": "assistant", "content": response.content})
response = client.messages.create(
    model="claude-opus-5-6", max_tokens=16000,
    messages=messages, tools=tools, container=container_id,
)
```